**Q: Is there one guiding idea behind Skill 8 (Integration and Synthesis) in the Bio-Research plugin's scientific-problem-selection skill?**

Yes. Its core principle is "Tell a compelling story with your choices," and the reason given is that humans love stories. Under that principle, a research project's story should contain six elements. The setting supplies the background and frames the problem. A problem statement follows, then the new idea or approach, and then iteration. The conclusion states what was learned and/or what is now possible. The sixth element is passion, which Skill 8 defines as authentic enthusiasm.